**Enterprise Frontier Safeguards on Google Cloud's Agent Platform: what it stores and what it covers**

Enterprise Frontier Safeguards (EFS) is a beta offering that customers can use on Google Cloud's Agent Platform. Its storage model places data in the customer's own cloud: Cloud Storage buckets inside the customer's Google Cloud project receive encrypted copies of the prompts and responses that fall under EFS. Google's EFS documentation lists the supported models and the enrollment steps.

Coverage has defined edges. The setup guide, which a customer obtains from its Anthropic account team, names specific endpoints and models, and EFS applies to those alone. Batch prediction is outside EFS on this platform, so a workload that runs through batch prediction gets no EFS coverage.

Access Transparency has a boundary of its own. It does not extend to requests made to Claude Models on Google Cloud (Google managed), and a team planning an EFS deployment there should not count on it for those requests.

The audience also determines which instructions apply. The standard Agent Platform setup is meant for a company that uses EFS for its own traffic. A company that intends to make EFS available to its own customers takes a different route and follows the Google Cloud setup steps for platforms, which are written separately.

Taken together, an architect evaluating EFS on Agent Platform checks four things early: that a beta is acceptable, that the needed endpoints and models appear in the setup guide, that the design doesn't depend on batch prediction being covered, and which of the two setup paths fits the company's role.